**About to start writing a skill that teaches our agent to handle slide decks. Before I sink a week into it, does something like that already exist?**

Yes: Anthropic's pre-built `pptx` skill covers PowerPoint. Claude Managed Agents (beta) offers pre-built skills for common document tasks, each identified by a short name: `pptx` for PowerPoint, `xlsx` for Excel, `docx` for Word, and `pdf` for PDF. Every workspace already has them, so there is no authoring or upload step, and you can attach one immediately with an entry like this in the agent's `skills` array:

```python
{"type": "anthropic", "skill_id": "pptx"}
```

Custom skills are the other type. Those you write yourself and upload to your workspace before attaching, so reserve that effort for expertise the four document skills don't cover.